A question about the API belongs with Anthropic Support at support.anthropic.com, a problem with the Claude Agent SDK is directed to the SDK documentation, and a bug in the sample app is filed at github.com/anthropics/sdk-demos/issues. This three-way routing applies to Anthropic's Electron spreadsheet sample, which is MIT-licensed, offered as-is, and not meant for production or use at scale. The sample is the Claude Agent SDK Excel Demo.